**Worked example: from risk assessment to monitoring choices**

Suppose a protocol writer is preparing a clinical monitoring plan (CMP) for a Phase 3 trial, following the NIH/FDA protocol template bundled with the clinical-trial-protocol skill in Anthropic's healthcare GitHub repository. The choices below are illustrative, since the template names factors and options without a formula linking them.

**Step 1: Fix the aim.** The template says a CMP ordinarily should concentrate on important and likely risks to critical data and processes, and on preventing or mitigating them. The writer therefore starts with a risk assessment, which identifies those risks.

**Step 2: Weigh the factors.** During the assessment the writer considers a range of factors, including the nine that the template names:

- complexity of the study design
- types of study endpoints
- clinical complexity of the study population
- geography
- relative experience of the Principal Investigator (PI), and of the sponsor with the PI
- electronic data capture
- relative safety of the study intervention
- stage of the study
- quantity of data

**Step 3: Set the three dimensions.** Type, frequency and extent of monitoring depend on those factors.

| Dimension | Examples in the template | Writer's illustrative choice |
|---|---|---|
| Type | On-site, centralized | Centralized |
| Frequency | Early, for initial assessment and training, versus throughout the study | Throughout the study |
| Extent | Comprehensive (100% data verification) versus targeted or random review of certain data (less than 100%) | Targeted review |

The template's example text spells out one form of the targeted option as "targeted data verification of endpoint, safety and other key data variables". A trial whose factors weigh differently could arrive at on-site monitoring with 100% data verification instead.